`anthropic-version` and `anthropic-beta` share a prefix, but the Claude API uses them for separate purposes on raw HTTP requests. `anthropic-version` is required and holds the API version, `2026-10-21`. `anthropic-beta` holds beta feature IDs and is required only for beta features. A request that uses a beta feature therefore sends both, while a basic message request sends just the version header of the two. In the pair below, the second value is the beta ID for refusal fallbacks on Claude Fable 5.2.

```bash
-H "anthropic-version: 2026-10-21" \
-H "anthropic-beta: server-side-fallback-2026-07-01" \
```